**Design note: reading key prefixes in Claude Desktop on 3P**

The Connection keys of Claude Desktop on 3P (third-party) group by prefix, and the prefix is the quickest way to tell look-alike settings apart.

Cloud vendor alone does not determine the prefix. AWS appears under `inferenceBedrock*` and, separately, under `inferenceAnthropicAws*`. The second group consists of `inferenceAnthropicAwsRegion`, `inferenceAnthropicAwsWorkspaceId` and `inferenceAnthropicAwsApiKey`, which the app labels Workspace region, Workspace ID and AWS API key.

Google Cloud follows the same split. Alongside the `inferenceVertex*` keys sit two independent ones: `inferenceAnthropicGoogleCloudProjectId`, labeled Google Cloud project ID, and `inferenceAnthropicGoogleCloudWorkspaceId`, labeled Claude workspace ID. A workspace ID therefore has two possible keys, and their app names differ: "Workspace ID" is the AWS key and "Claude workspace ID" is the Google Cloud key.

Azure AI Foundry uses `inferenceFoundry`. The resource name is held by `inferenceFoundryResource` and the base URL by `inferenceFoundryBaseUrl`. Both also work with the Admin Console.

Prefixes separate the OIDC (OpenID Connect) sign-in keys too. Under the gateway prefix, "Gateway SSO IdP (OIDC)" is `inferenceGatewayOidc` and "Gateway sign-in flow" is `inferenceGatewayOidcAuthFlow`. Under `inferenceIdp`, short for identity provider, "Identity provider (OIDC)" is `inferenceIdpOidc` and "Identity provider sign-in flow" is `inferenceIdpAuthFlow`. The spelling of the two flow keys is not symmetrical: the gateway one contains `Oidc` and the identity provider one does not.